**Why `stop_details` shows up on each response**

A developer who sees `stop_details` on all responses, including ones that ended normally, may be looking at the effect of one Claude API feature. That feature also allows a request to pause, whether or not it streams. Its use falls under the Beta Services section of the Service Specific Terms and under the customer's agreement with Anthropic, such as the Commercial Terms of Service. The feature is Resumable Messages, currently in beta, and `resumption-2026-10-08` is its beta header.